Getting a failure report from a 4-minute test run, without blocking Claude for those minutes, takes three Claude Messages API requests. First the user's task prompts a `run_tests` call. Next the application replies at once with `status: "running"`, and Claude announces the run and calls the `wait` tool. Finally, after the tests end, one message answers `wait` (`toolu_02`) and gives `run_tests` (`toolu_01`) its outcome, and Claude names the failing test. This is the typical async tools flow.

```json
{ "role": "user", "content": [
  { "type": "tool_result", "tool_use_id": "toolu_02", "content": "A result arrived." },
  { "type": "tool_result", "tool_use_id": "toolu_01", "content": "227 passed, 1 failed: test_login" }
] }
```